# Decision guide: what to ask the analyzing-financial-statements skill

Anthropic's claude-cookbooks repository includes a custom skill, analyzing-financial-statements, that calculates ratios from financial statements. Using it takes three steps: you provide the data (income statement, balance sheet, cash flow), you specify the ratios or say "all", and the skill returns the calculated ratios with industry-standard interpretations. The middle step is where you make a choice.

**If you want broad coverage,** use "all" for a comprehensive analysis. A general request is also possible, as in this example from the skill's SKILL.md: "Calculate key financial ratios for this company based on the attached financial statements".

**If liquidity is the concern,** the relevant measures are the current ratio, quick ratio and cash ratio. The file's matching example is "Analyze the liquidity position using the balance sheet data".

**If profitability is the concern,** ask for any of ROE (return on equity), ROA (return on assets), gross margin, operating margin and net margin.

**If you need a single number,** state the figures in the question. The file shows this by asking for a P/E (price-to-earnings) ratio from a stock price of $50 and annual earnings of $2.50 per share.

Whichever route you take, weigh the four limitations that the skill lists for itself:

- Accurate financial data is required.
- Industry benchmarks serve as general guidelines.
- Some ratios may not apply to all industries, which bears on an "all" request as well as a narrow one.
- Historical data doesn't guarantee future performance.